Before rolling out a cross-tool search assistant to her department, an operations lead wants to know what happens when things go wrong partway through a search. The search-strategy skill of the enterprise-search plugin, published in anthropics/knowledge-work-plugins on GitHub, defines four fallback cases for Claude. A source here means one connected tool, such as chat or email.

First, a source may be unavailable: Claude is told to skip it, search the rest and note the gap. Second, a source may return no results, which calls for broader terms, removed date filters and alternate keywords. Third, all sources may return nothing, and Claude then suggests query modifications to the user. Fourth, a search may be rate limited: Claude notes the limitation, returns results from other sources and suggests retrying later.